**Debug output that must skip one field of a compacted reply**

While debugging a C# program that uses Claude API compaction (beta), it is tempting to print everything a response block contains. One value has to stay off the screen and out of log files, because secrets can end up in it. A progress line may still say whether compaction worked, as long as it prints only a null check. The value to protect is the `Content` property of `BetaCompactionBlock` in the Anthropic C# SDK.

```csharp
// compaction is a BetaCompactionBlock; print the check, never the value
Console.WriteLine($"compacted: {compaction.Content is not null}");
```